**Q: We hit the session budget while some scripts were paused because the agent had too much output to read. One call is waiting for my answer. Should I answer first or raise the budget first?**

Change the budget first. In Claude Managed Agents with async tools (beta, header `managed-agents-2026-04-01`), the server can pause scripts when the agent has a lot of unread output. At the budget cap, it ends those paused scripts once none of that thread's calls is running or waiting on you.

To keep them, raise or remove the budget before any open call on that thread gets a result. Your answer gives the waiting call its result, so for a call that waits on you, the budget change has to come before you answer.